Developers who have built agents before have probably written code that lets the model reason, invoke a tool, read what comes back, and go around again until the task is complete. Those who would rather not write and operate that cycle can have it hosted on Anthropic's infrastructure instead. The product that provides this hosted agent loop is Claude Managed Agents.